**Q: If I forget to copy the settings file, I assume the Claude Code Migration Kit just carries on without the deny rules and nobody notices?**

No, two prompts check for it. Prompts 03 and 04 of the Claude Code Migration Kit verify that `.claude/settings.json` exists in the repository being migrated, and they refuse to fan out, meaning launch parallel agents, if it is missing. The unnoticed failure you describe has happened, though. The kit's `templates/settings.README.md` reports that in Run 2 the install was silently skipped, and the deny rules were never active for the entire run. Install the file yourself before prompt 03:

```
cp templates/settings.json <target repo>/.claude/settings.json
```